When `shrink` refuses on every profile for a full window, one possible cause is an audit gap left by restarting the OpenShell gateway. The gateway's log buffer lives in memory, so each sandbox for which the collector held a cursor, whether running or stopped, ends up with a gap. The same restart cuts off all sessions on the host: the Docker driver stops every sandbox at gateway shutdown, and workers connect through the gateway. ARCHITECTURE.md for the openshell-policy quickstart in claude-quickstarts lists this as an open point and proposes letting `shrink`, a policy-diff command, skip gaps on sandboxes without a worker then.